A contractor named Tomás copies a colleague's command for testing a Model Context Protocol (MCP) server, and his shell replies that it cannot find `mcp-inspector`. He is on a borrowed laptop and would rather not install anything globally.

The colleague's command assumes the installed `mcp-inspector` binary of the MCP Inspector. Without a global install, the same CLI command works when it is prefixed with `npx @modelcontextprotocol/inspector` instead, and the rest of the line stays as it was.

```bash
# With the binary installed
mcp-inspector --cli node build/index.js --method tools/list

# Without a global install
npx @modelcontextprotocol/inspector --cli node build/index.js --method tools/list
```

Both lines spawn the server with `node build/index.js`, send the one request named by `--method`, print the result and exit. Tomás uses the second form.